**Q: For a routine procedural event, say a hearing, I'd expect claude-for-legal's `matter-update` skill to ask about just a couple of log fields. Is that how it's written?**

Yes. The `matter-update` skill in the litigation-legal plugin of anthropics/claude-for-legal says that procedural updates, a category that includes motions, orders, hearings and deadlines being set, usually touch only `stage` and `next_deadline` in the matter log. A settlement offer points to a different group of fields: the skill says it might touch `materiality`, `exposure_range` and `status`. Both statements are hedged with "usually" and "might," and they illustrate the skill's general rule that Claude should prompt only for fields the event type is likely to affect.